A freelance developer is estimating a Zoom project and wants to know which basic meeting features are one hop away and not limited to Windows.

The partner-built Zoom plugin in Anthropic's knowledge-work-plugins repository has a navigation guide for the Zoom Windows Meeting SDK, a tree of singletons that developers traverse. Directly under `IMeetingService` it lists twelve cross-platform leaves, interfaces available on all platforms with nothing beneath them: `IMeetingAudioController`, `IMeetingShareController`, `IMeetingChatController`, `IMeetingRecordingController`, `IMeetingParticipantsController`, `IMeetingWaitingRoomController`, `IMeetingWebinarController`, `IMeetingRawArchivingController`, `IMeetingReminderController`, `IMeetingEncryptionController`, `IMeetingConfiguration` and the utility `IListFactory`, which creates SDK list objects.

Each one takes a single getter call, such as `GetMeetingChatController()` or `GetMeetingWaitingRoomController()`. The encryption controller's getter is named differently from its interface: `GetInMeetingEncryptionController()`.